A freelance consultant, Olu, is packaging instructions for a client's Claude setup. One file is three lines that he would rather type straight into the Terraform configuration, and another already sits on his disk. He needs to know how to describe each.

The `anthropic_beta_skill` resource of the Anthropic Terraform provider manages a Claude skill, a directory of files with a `SKILL.md` at its root, and each file gets a `file` block. Every block requires a `path`, the file's path in the skill, such as `"my-skill/SKILL.md"`. It also takes exactly one of two attributes: `content`, the file's content as UTF-8 text, or `source`, the path of a file on disk to upload. Olu uses one of each, never both in one block:

```terraform
file {
  path    = "my-skill/conventions.md"
  content = "- lowercase keywords\n- one clause per line\n- prefer CTEs\n"
}

file {
  path   = "my-skill/SKILL.md"
  source = "${path.module}/my-skill/SKILL.md"
}
```